**Avoiding a failed database restore on Kubernetes (self-hosted Claude Managed Agents)**

A restore can fail after a self-hosted Claude Managed Agents upgrade on Kubernetes if the dump tool and the database server are on different major versions. For example, a version 16 server needs a version 16 tool. The server is 16 or later, and the tool to match with it is `pg_dump`. Test its database connection before upgrading. With a default install, look for the database password in the Kubernetes Secret named `cma-server-db`.